When auditing a harness that switches Claude models within a conversation, sort the preserved-thinking mismatch entries by which check raised them. Entries saying that history ahead of a thinking block changed are real findings, and they carry the name `prefix_binding_mismatch`. The other kind arises because the current model cannot read a block from the earlier model, so the block is dropped. Those are a normal, unbilled result of the switch, labeled `model_binding_mismatch`.